MagicSchool's moderation system sets off two things when it flags a student message. First, the teacher receives an in-app alert, and site or district admins control notification by email. Second, the K-12 platform's separate Claude-powered student AI tools respond directly to the student, which may include relevant resources or recommendations as appropriate. What follows varies by district, because each district is governed by its own policies and protocols.